**Fixing an MCP server's tools by hand**

A developer who wants a toolset made of an exact set of entries, with no tool lookup on the Model Context Protocol (MCP) server, can supply the list in the Messages API request. This needs MCP connector beta header `mcp-client-2026-11-21` or `mcp-client-2026-09-15`. Set-level defaults in `default_config` and per-tool overrides in `configs` still apply, and the response carries no `mcp_tool_listing` block for that server. Take the array from an earlier listing block, which records what the server returned, and place it in the `tools` field of the server's `mcp_toolset`.